**Q: Given only a saved Claude API response, can I work out whether a web search was direct or went through dynamic filtering?**

Yes. Dynamic filtering, in which Claude writes and runs code that filters search results before they reach the context window, leaves two marks. The response includes the code execution tool's result blocks, and each nested `server_tool_use` and `web_search_tool_result` pair has a `caller` field that identifies the code execution call behind the search.

The feature requires `web_search_20260209` or later, with Claude 4.6 and later models or Claude Mythos Preview. Microsoft Foundry and Claude Models on Google Cloud (Google managed) offer only the basic tool without it. On `web_search_20260318` and later, `"response_inclusion": "excluded"` drops the nested pairs that a completed code execution call consumed, so those won't be in your saved response.